The `thinking_tokens` count, found at `usage.output_tokens_details.thinking_tokens`, gives a direct meter of thinking spend for a single Claude API request. It is usable only where the response carries it, so check that it is present in the logged usage data before building a cost profile on it. When it is there, the share of output spend that went to thinking can be read from logs instead of being estimated from the code.

```
usage.output_tokens_details.thinking_tokens
```